An IT helpdesk team fills its knowledge base by sending employees' common questions to Claude in bulk. To spot the declined ones, a developer has been searching the answer text for apologetic phrases, which depends on guessing the wording.

Claude's batch processing marks these cases in a field. A request that a safety classifier declines has the result type `succeeded` and the stop reason `refusal`. With the Python SDK, the developer sets `MESSAGE_BATCH_ID` to the ID of a batch that has ended and walks through its results:

```python
client = anthropic.Anthropic()
batch_id = os.environ["MESSAGE_BATCH_ID"]

refused = []
for entry in client.messages.batches.results(batch_id):
    result = entry.result
    if result.type == "succeeded" and result.message.stop_reason == "refusal":
        refused.append(entry.custom_id)
```

The `refused` list now holds the `custom_id` of every declined question. Batches have no server-side fallback, so these are the ones to send to another model.